An `available_on_other_model` token in Resumable Messages expires after 5 minutes. That is far shorter than the lifetime of a regular resumption token, the value that a stopped Claude response returns so a later request can continue the turn: the regular token expires 24 hours after the response that returned it. Resumable Messages is a Claude API beta feature, enabled with the header `resumption-2026-10-08`.